# Memo to a Budget Owner: Request to Extend a Claude Eval Tuning Run

*An illustrative memo from an eval hill-climbing loop, in which a Claude-powered meeting summarizer is changed and re-scored on a fixed eval round after round, with cost as a guardrail.*

**Request.** The next round would exceed the ceiling you set. Going over requires your approval in advance, so nothing is running. The score on the held-out test set is still clearly rising, which makes the ceiling a point for your decision and not an automatic stop.

**Whether the rise is believable.** Our scores are model-graded. When such a score jumps further than a change could reasonably explain, a gamed judge is more likely than a better app. The last jump looked large, so we spot-checked summaries by hand, and they held up. We also distrust any gain that cannot be traced to a behavior, since it is as likely noise or a measurement artifact. Each gain so far has an identified cause.

**What extra rounds will not fund.** Action-item extraction has not moved in three rounds. That is the signal of a wall. We will write no more prompt content for it until we know whether the failure belongs to the grader, to the harness or to a structural limit.

**How we hold token use down.** Prompts tuned over many rounds collect vague advice that no test could falsify. It costs tokens and dilutes the instructions that matter. A de-fluff pass strips it out in every round and will continue.

**Options.**
1. Approve further rounds under a new ceiling (recommended while test is climbing).
2. Stop here and take the best version so far.